**My logs print things like `end_turn` and `budget_reached` next to idle events. Can someone translate these into plain English?**

Those are values of `stop_reason.type`, which Claude Managed Agents attaches to each `session.status_idle` event to say why the session stopped working:

- `end_turn`: the agent completed normally.
- `retries_exhausted`: the session failed terminally, and `sessions.retrieve()` shows the error state.
- `budget_reached`: the session hit its spend cap and paused. Changing or removing its `budget` resumes it; sending events doesn't.
- `requires_action`: the agent needs an event from your client, such as a tool confirmation or a custom tool result.

Only `requires_action` tells you to stay on the stream and respond. On a self-hosted sandbox, that reason with nothing pending to answer means the worker failed its claimed work item.